**Four misreadings of API key fields in the Claude Admin API**

The Claude Admin API describes each API key in an organization with three fields that answer separate questions: `expires_at` says when the key stops being valid, `principal` says whom it acts as, and `scope` says where it can work. The mistakes below come from mixing those questions up.

**"A null `expires_at` means the date failed to load."** The value `null` has a defined meaning. It marks a key that has no expiration. Keys that do expire carry their expiry time in this field.

**"A null `principal` means the record is incomplete."** A workspace key has `null` there by design. The other two key types name an identity:

```json
{"type": "user_actor", "user_id": "user_..."}
```

```json
{"type": "service_account_actor", "service_account_id": "svac_..."}
```

The first shape belongs to a personal key, which acts as a user. The second belongs to a service account key, which acts as a non-human identity whose ID begins with `svac_`.

**"`principal` tells me which workspace the key reaches."** That information is in `scope`. For a key confined to one workspace, `scope` is `{"type": "workspace", "workspace_id": "wrkspc_..."}`.

**"Every key's `scope` names a workspace."** A key scoped to the organization has `{"type": "organization"}`, with no workspace ID inside, and it can work in several workspaces. Code that reads `workspace_id` out of `scope` should check `type` first.

As a combined reading, a key with a `service_account_actor` principal, an `organization` scope and a `null` expiry acts as a service account, can work in several workspaces and has no expiration.